**Briefing for administrators: reporting changes in Claude Code 2.1.323**

The changelog for Claude Code 2.1.323, the agentic coding tool from Anthropic, lists several items that concern people who administer an organization. They touch Claude Tag, Code Review and telemetry.

**Claude Tag and the Compliance API.** Claude Tag sessions started in Slack were added to the Compliance API. The addition is for Enterprise plans and is in beta. It supports two operations: listing the sessions and reading their transcripts.

**Claude Tag network events.** The Network events tab of Claude Tag's Activity page gained a Scope filter. With it, an admin can download the events of one scope instead of the events of the whole organization.

**Turning Claude Tag off.** An admin who turns off Claude Tag for the organization now passes through a confirmation step, and its dialog says what stops.

**Code Review costs.** Code Review admin settings gained a Download CSV button that exports review costs per repository. The export offers two sets of choices:

- Period: month, week or day.
- Coverage: one repository, one GitHub organization or all.

**OpenTelemetry exports.** Claude Code reports some MCP servers by name in its OpenTelemetry exports. Version 2.1.323 changed which servers those are: the list now follows the current connector directory. An organization that reads server names from these exports may see a different set of names after the update.